**A colleague says the activity ID never belongs in `metadata.uid`, since that slot identifies the OCSF event. I put it there for our Compliance API Security posture data. Who's right?**

It depends on the version of the Open Cybersecurity Schema Framework (OCSF). Anthropic's mapping for Security posture activities uses OCSF 1.6.0, and there you copy the activity's `id` to `metadata.uid` unchanged:

```json
{ "metadata": { "version": "1.6.0", "uid": "activity_01Kp5RvNd8Wc3TgMy6BxQf4Z" } }
```

Your colleague is describing OCSF 1.7.0. In that version, `metadata.uid` is the identifier of the OCSF event itself, and the identifier that came from the originating system is held in `metadata.original_event_uid`. You are correct for 1.6.0, and your colleague's reading applies if you validate against 1.7.0.